**The wait tool entry: two costs of adding it late**

The wait tool is an entry in `tools` that accompanies async tools in the Claude Messages API. It belongs in the first request of the conversation. Introducing it afterward has two possible costs. The prompt cache is invalidated, because `tools` has changed. The prefix check used by preserved thinking can also fail, and that second risk applies to editing the entry as well as to adding it.